Moving a member of a Claude Enterprise organization to the `managed` role takes two scopes together: `write:members` alone is not enough, and `write:rbac_groups` is required as well. The only other role that a Claude Enterprise organization accepts in this call is `user`. Either value is sent in the `role` body parameter of the Claude API's Update User endpoint, `POST /v1/organizations/users/{user_id}`.